A credential vault for agents has a name meant for people, a unique identifier, and whatever key-value pairs have been attached to it. The Anthropic Terraform provider, in public beta, makes all three readable through its `anthropic_beta_vault` data source. The human-readable name arrives as the String `display_name`, the identifier as the String `id`, and the arbitrary pairs as `metadata`, a Map of String. None of them can be set here, because each is read-only.

```hcl
data "anthropic_beta_vault" "credentials" {
  vault_id = "<unique identifier of the vault>"
}

output "vault_display_name" {
  value = data.anthropic_beta_vault.credentials.display_name
}
```